# Troubleshooting: records that seem incomplete or out of date in the Compliance API feed

These entries cover activities returned by `GET /v1/compliance/activities`.

**A Claude Security token was revoked, but no record shows it.**
The type `claude_security_access_token_revoked` appears when a user revokes one of their own personal access tokens for the Claude Security API, and it names the token in `token_id` (`sctk_...`). Not every revocation is recorded. Those made outside Claude Security are one example, so a missing record does not prove that the token is still active.

**The creation record has no token value.**
That is expected. `claude_security_access_token_created` holds the tagged ID in `token_id` and, optionally, the expiry as a date-time in `expires_at`. The token itself is never recorded.

**A finding update has no `access_via`.**
On `claude_security_finding_updated`, recorded when a Claude Security finding is resolved or reopened, this field explains how the actor was authorized. Three situations leave it out: an automated process made the change, no project relationship was involved, or the event predates the field. When present, it is "unspecified" or one of these:

- "owner": the actor owns the scan project.
- "member": the actor was added individually.
- "organization_share": the project is shared with the actor's organization.
- "organization_admin": the actor administers the organization's security scanning.
- "organization_capability": an all-projects capability such as "Manage all projects" applied, and these reach every project in their workspace.

**An artifact marked as deleted is available again.**
Look for `claude_published_artifact_restored` with the same artifact in `claude_published_artifact_id`. It means that Anthropic had unpublished the published artifact and then made it available again, which reverses any `claude_published_artifact_deleted` activity recorded for it.